**Q: Hi, first week on call. We run the Claude Enterprise MCP tunnel with Docker Compose, no Kubernetes. How do I see when the server certificate runs out?**

Change into the install's deployment directory and read the certificate file with OpenSSL:

```bash
sudo openssl x509 -in data/tls.crt -noout -enddate
```

The path `data/tls.crt` is relative, which is why the directory matters. Repeat the command on each host, because only the first host renews the certificate and any added hosts depend on someone copying the new one over.

With the setup token or "Your own CA" option, the date stays about 30 days away or more while renewal works. Something nearer, or already past, indicates that the certificate expired or didn't renew.